Can a federated admin token on Claude Platform create a `workspace:manage_tunnels` rule, or update the issuer behind one? It cannot. Rule creation and modification are open to it only for `workspace:inference` and `workspace:developer` rules, and any issuer backing a rule with a different scope is closed to its updates. It does keep Admin API access to API keys, workspaces, invites, and organization members. These limits apply to Workload Identity Federation access tokens with the `org:admin` scope.